**Were the workshops at Code with Claude London: Extended written from scratch for outside attendees?**

No. Anthropic described the workshops on 20 May 2026 as the same hands-on sessions it uses to train its own technical staff, adapted for attendees. They covered shipping a first managed agent, giving it memory, writing evals (evaluations) that move the score, and composing multi-agent systems. The sequence then put all of that to the test in a live agent battle. These were laptops-open sessions from Anthropic's Applied AI team.